**Q: My understanding is that CodeRabbit valued Claude for reading beyond syntax, at the level of architecture. Did anyone there actually say so?**

Yes. Aravind Putrevu, Developer Relations Lead at CodeRabbit, said it in Anthropic's case study on the company: "Claude demonstrates an exceptional ability to grasp not just syntax, but underlying architectural patterns and implementation nuances." The remark appears in the explanation of why CodeRabbit, an AI code review platform, chose Claude after evaluating multiple AI models. It is Putrevu's own assessment, and he did not name a Claude model version. It fits what CodeRabbit had been looking for, which was an AI that could understand code semantics, programming patterns and developer intent.